A university research-computing group already runs its agents' shell commands on campus machines. Now it wants the agents themselves and the record of past sessions stored in its own data center, next to the job archive it already maintains.

A self-hosted sandbox doesn't cover that, since it moves only tool execution. The matching option is self-hosted Claude Managed Agents, in which you run the entire Managed Agents service rather than just the sandboxes. Agents, sessions and session history are then stored on your own infrastructure. The group should not expect this to cut off traffic to Anthropic: by default, each model request still sends the conversation history and tool results there. Claude Managed Agents is in beta, and access to the self-hosted service is requested by contacting your Anthropic account team.